**Design note: late-attached MCP servers in a Python assistant on `claude-opus-5-6`**

Our assistant begins with one custom tool, `get_weather`, and attaches a calendar server through the MCP connector (the Claude Messages API feature for remote MCP servers) only once a user asks about scheduling. Adding a server mid-conversation is in beta.

**Request shape.** The regular tool remains in `tools`, and the system message carrying the `tool_addition` block follows the user turn. In this sketch, `servers` is the list of connection details and `weather_tool` is the `get_weather` definition:

```python
response = client.beta.messages.create(
    model="claude-opus-5-6",
    max_tokens=1024,
    betas=["inline-tools-2026-09-15", "mcp-client-2026-09-15"],
    mcp_servers=servers,
    tools=[weather_tool],
    messages=[
        {"role": "user", "content": "What is on my calendar tomorrow?"},
        {"role": "system", "content": [{
            "type": "tool_addition",
            "tool": {
                "type": "tool_definition",
                "definition": {"type": "mcp_toolset", "mcp_server_name": "calendar"},
            },
        }]},
    ],
)
```

**Toolset configuration.** We keep one builder for `mcp_toolset` objects. Whatever would be valid in `tools`, `default_config` and `configs` included, is the same object we place in `definition`.

**Later turns.** The response includes an `mcp_tool_listing` block recording the tool list the API fetched. We store the assistant message unmodified, replay it, and keep both values in `betas`. The API then relies on the recorded list and skips a fresh request to the server. Pinning the server's tool list is the alternative should we want to set the list ourselves.

**Retention.** These requests use the MCP connector, so its data retention terms continue to govern them.